**Q: I skimmed the Token Efficiency Audit page in the Claude marketplace a while back, and I remember it calling itself SOSA Level 2. Do I have that right?**

The level is 3. The marketplace listing for Token Efficiency Audit describes it as a "SOSA Level 3 plugin" that audits and optimizes token usage across skills, scheduled tasks, plugins and MCP connectors. The listing also ties the plugin to one set of requirements, saying that it "Enforces the Orchestrated pillar's efficiency requirements (O6)." In that sentence, Orchestrated is the name of the pillar, and O6 is the label given to its efficiency requirements. The level and the enforcement claim are both the listing's own description of the plugin.